**Q: New to all this. What exactly is Claude in Chrome? And if we use it with Claude Desktop on third-party (3P), does it bypass our inference provider?**

A: Claude in Chrome is Anthropic's browser extension. It lets Claude work inside the user's own Google Chrome or Microsoft Edge, with the tabs and sign-ins the user already has there. When it's on in Claude Desktop on 3P, Claude can open tabs and work in them during tasks and Code sessions.

It doesn't bypass your provider: model requests still go to your organization's inference provider while Claude uses the browser. On 3P, the extension is available only to organizations managed from the Enterprise Admin Console.